Lucia's Model Context Protocol (MCP) server publishes one address pattern for a design team's shared folder, which mixes PNG mockups, Markdown notes and spreadsheets. She is unsure which content type to declare for the pattern.

In this case she declares none. Under MCP specification 2026-07-28, a resource template's `mimeType` is only included if every resource matching the template has the same type, and her folder is mixed.

A resource template definition includes `uriTemplate`, an RFC 6570 URI template for constructing resource URIs, and `name`. The fields `title`, `description`, `icons`, `mimeType` and `annotations` are optional. Her definition could be:

```json
{
  "uriTemplate": "file:///{path}",
  "name": "Design Files",
  "description": "Access files in the shared design folder"
}
```

A template matching only PNG images could add `"mimeType": "image/png"`.